**What happens in the review-reputation worked example when the owner doesn't like the wording of a drafted reply?**

He edits it before approving, and the correction is saved. In the worked example for the review-reputation skill in Anthropic's small-business plugin, Dana R. left Okonkwo Mechanical a one-star Google review on Jul 12 about waiting nine days for a part. The draft reply contained the general line "we've changed how we order parts." Owner Ray Okonkwo replaces it with "we now order the part before the tech leaves," because that is what actually changed at the business. The reply ends up naming the specific fix in place of a vague claim, and Ray's correction goes into the voice profile notes.